A shared-services IT manager runs one network for many agencies. His list of approved Claude for Government accounts has grown over time, and after he adds a 65th entry to the gateway rule, requests start coming back with HTTP 400.

He has passed the limit of the tenant restriction feature. The proxy names the permitted tenants in the `Anthropic-Allowed-Tenant-Ids` header as comma-separated tenant IDs:

```text
Anthropic-Allowed-Tenant-Ids: umb_00000000-0000-4000-8000-000000000000, umb_11111111-1111-4111-8111-111111111111
```

That header can list at most 64 tenant IDs. Claude for Government rejects a request whose list contains more than 64 with HTTP 400 and the error code `tenant_restriction_header_invalid`, treating it as a malformed header. To fix this, he needs to bring the list back to 64 IDs or fewer.